An e-book publisher's production tool needs more than a lone agent, and the developer can't tell which arrangement suits which job.

For multiagent orchestration in Claude Managed Agents (beta), dynamic workflows are the fit for most work that needs more than one agent. A workflow is a program, written by the agent, that runs many agents and merges their results. Checking footnotes across a large backlist belongs here.

Subagents, to which the agent delegates directly, fit two cases: the agent must follow up after a report, or it needs listed specialists with their own system prompts and tools. A house-style editor that gets asked to revisit chapter four meets both.

An advisor fits when one agent should do the job but wants an advisor model's judgment at key moments, such as a final review of jacket copy. Amazon Bedrock has no advisor models and takes only the `coordinator` type.